# How to submit a Claude plugin for review in your organization

These steps are for a member of a Claude Team or Enterprise organization whose Owner has set **Publishing** to **Requires review**. The goal is to get a plugin you created or uploaded into your organization's library.

1. **Finish your edits first.** Submitting freezes the version under review. Changes you make afterward aren't part of the request.
2. **Open the plugin.** Go to your plugins at https://claude.ai/customize/plugins/yours and open the one you want to publish.
3. **Select Publish to org.** It's at the top of the plugin's page.
4. **Propose how the plugin installs for members.** The choices are **Available to install**, **Installed by default**, and **Required**. This is a proposal only: the reviewer sees it and can change it before approving.
5. **Submit and wait for the decision.** An Owner approves or denies the submission, and you're told the outcome by email. You can't approve a submission of your own.
6. **Check the status on the plugin's page.** The page shows whether the submission is waiting for review, denied, or published. If you change your mind while it's still waiting, withdraw it from that same page.

There is one exception to the wait. If you're someone who can approve what members publish, your own plugin can skip the review.